**One number for a prompt's performance**

A single, objective number to improve comes from averaging the grader scores once all test cases in a prompt evaluation have run. In Python, where `results` is the list of dictionaries returned by calling `run_test_case` on every test case and each dictionary has a "score" key:

```python
from statistics import mean

average_score = mean([result["score"] for result in results])
print(f"Average score: {average_score}")
```

Claude Academy's course on Claude with Google Cloud's Vertex AI places the loop over test cases and this calculation inside a function called `run_eval(dataset)`, which also returns `results`.